**I'm new to hooking Claude up with Linear. If I want it to leave a comment somewhere, or look at our cycles, is there anything for that?**

There is, for both. The Linear connector, available through the Claude marketplace, includes two comment tools: `list_comments` and `create_comment`. The second is the one named for adding a comment. For cycles, the connector lists a single tool, `list_cycles`; no other tool among its 22 has "cycle" in its name. The marketplace description of the connector mentions planning cycles as one of its uses, next to creating and updating issues, tracking progress and coordinating development tasks.